`meeting_audio.pcm` is the optional debug file written by the Linux transcription bot example in the Zoom plugin (anthropics/knowledge-work-plugins). It holds the raw meeting audio. The bot's audio delegate, `TranscriptionAudioDelegate`, keeps a `std::ofstream` named `debug_file`, opens it with `std::ios::binary` in the constructor, writes every mixed-audio buffer to it, and closes it in the destructor.

```cpp
// constructor
debug_file.open("meeting_audio.pcm", std::ios::binary);

// in onMixedAudioRawDataReceived
if (debug_file.is_open()) {
    debug_file.write(buffer, buffer_len);
}

// destructor
if (debug_file.is_open()) {
    debug_file.close();
}
```